**Listing a local and a remote server in one file**

Marisol is building two MCP servers, one launched locally with Node and one hosted at a URL. She is tired of retyping connection details each time she tests them.

The MCP Inspector reads servers from a catalog (its writable list, passed with `--catalog`, default `~/.mcp-inspector/mcp.json`) or from a read-only config file (`--config`). Both use the familiar MCP client config shape, an `mcpServers` object, with Inspector settings placed inside each server's entry:

```json
{
  "mcpServers": {
    "my-stdio-server": {
      "command": "node",
      "args": ["build/index.js"],
      "env": { "API_KEY": "..." }
    },
    "my-modern-server": {
      "type": "http",
      "url": "https://api.example.com/mcp",
      "protocolEra": "modern",
      "modernLogLevel": "info",
      "headers": { "X-Tenant": "acme" },
      "roots": [{ "uri": "file:///Users/me/project", "name": "project" }]
    }
  }
}
```

The stdio entry gives `command`, `args` and `env`, while the HTTP entry gives `type` and `url`. When the Inspector saves an entry, each `env` key stays in the file with an empty value and the real value moves to its secret store.